Leila, an administrator at an engineering consultancy, switched off locally running tool servers for her whole organization. A signed-in developer mentions that his local database MCP server still starts in Claude Code.

The server is on the `allowedMcpServers` list in his computer's managed settings. While **Allow local MCP servers** is off in the Enterprise Admin Console, the local servers on that list keep running, with or without `allowManagedMcpServersOnly`.

They keep running unless the console has its own list. Leila can put an `allowedMcpServers` list in the console's JSON or fill in **Allowed plugin MCP servers**. Either step also makes the computer's allow rules for MCP tools, resources, and skills stop applying. In Claude Code before 2.1.337, the computer's `allowedMcpServers` stops applying at sign-in unless the computer also sets `allowManagedMcpServersOnly`.